Rafael, a bioinformatics researcher, installed Claude Code with Homebrew months ago. A labmate who used the native installer has a much newer version, while Rafael's never changed.

Native installations of Claude Code auto-update, but installations from Homebrew, WinGet, apt, dnf, and apk do not by default. Rafael has to upgrade by hand, with the command that matches the cask (Homebrew's package) he installed:

```bash
brew upgrade claude-code
```

If he had chosen the `claude-code@latest` cask:

```bash
brew upgrade claude-code@latest
```

A lab member on Windows who installed through WinGet runs this instead:

```powershell
winget upgrade Anthropic.ClaudeCode
```

Those with apt, dnf, or apk installations upgrade manually through their Linux package manager. Upgrading brings the latest features and security fixes.